**Someone told me every code execution call gets cut off at 90 seconds. True?**

Not quite: the 90-second figure applies to a narrower case. In the Claude API's code execution tool, any tool call that runs beyond the maximum execution time returns the error code `execution_time_exceeded`. That is the general rule.

The 90 seconds is an additional wall-clock limit on each REPL cell (a unit of code run in the interactive interpreter), and it applies when you use programmatic tool calling from within the sandbox. That feature comes with tool version `code_execution_20260120` or later. Claude Haiku 4.5 accepts those newer versions, but programmatic tool calling isn't available on it, and they behave like `code_execution_20250825` there.